A tax adviser at a mid-sized firm has a stack of long contracts and filings to get through. She will only use a tool whose answers rest on authoritative material and whose accuracy has been checked by people who know the field.

Thomson Reuters' CoCounsel is aimed at legal and tax professionals in her position. According to Anthropic's guide "Building effective AI agents," Thomson Reuters uses Claude in Amazon Bedrock to power CoCounsel. The product delivers expertise from 3,000+ subject matter experts and over 150 years of authoritative content.

CoCounsel processes complex contracts and tax documents, which are the two kinds of paper on her desk. On her second condition, the guide says the platform achieves rigorous accuracy through expert validation.